**Why designs or decks still import under a Default row**

Designs or slide decks can still reach a device through an import in Claude Desktop on third-party (3P) when nothing has written an explicit `false` for them. In the Enterprise Admin Console, this is the state of a row marked **Default**: no key is sent for it, so nothing is excluded. The fix is to toggle the relevant switch, **Design** or **Slides**, on and then off again, and finish by clicking **Save changes**. That sequence gives the key the value `false`.